**The Standard Webhooks specification in organization webhooks**

Standard Webhooks is the specification that Anthropic follows when it delivers events to an organization webhook endpoint, a URL you register to hear about your organization (beta on the Claude API). Every delivery includes three headers: `webhook-id`, `webhook-timestamp`, and `webhook-signature`. Your receiver should treat an event as untrusted until it has verified the signature with the endpoint's signing secret, a `whsec_`-prefixed value created along with the endpoint. Any Standard Webhooks library can perform the verification.